New model capabilities and experimental features on Claude Platform can be reached ahead of their arrival in the standard API, and a beta header is the means of reaching them. Automatic summarization of older context at a token threshold is currently in that beta stage. A developer who wants a long Messages API conversation condensed this way is using threshold compaction, and the header that the request has to carry for it is `compact-2026-01-12`.